**`owner` and the organization installation preference fields (Plugins API)**

`owner` on a Claude Enterprise Plugins API plugin object takes one of two shapes:

```json
{"type": "organization"}
```

```json
{"type": "user", "user_id": "user_..."}
```

The second shape marks a plugin in a member's personal marketplace. Ownership determines two other fields. On an organization-owned plugin, `organization_installation_preference` holds the organization-wide installation setting, which controls who can use the plugin, and `organization_installation_preference_inherited` tells whether that value comes from the marketplace's default. On a member-owned plugin, both fields are `null`.